Killing the existing instance, starting a fresh one and then checking the status is a remedy given in the Zoom plugin for Claude, in the anthropics/knowledge-work-plugins GitHub repository, for Linux systems that use the Zoom Video SDK:

```bash
pulseaudio --kill
pulseaudio --start
pulseaudio --check
```

The plugin's video-sdk skill lists this sequence under the issue of PulseAudio not starting.